# Worked example: a Monday at an online candle shop

Dana sells candles through Shopify and has added the Claude Small Business plugin, which needs a Pro, Max, Ultra, Team or Enterprise plan and installs in Claude on the web or the desktop app. The plugin's skills are task instructions that Claude follows when she picks one with `/` or describes a job.

**Morning review.** She runs `/marketing-monday`. This command chains the `growth-pulse` and `review-reputation` skills and gives her one page on growth to open the week: what's working, what customers are saying and what competitors changed.

**Ads.** Next she asks, "Where is my TikTok ad money going?" The matching skill is `ad-manager`, which shows what ads are earning and wasting and suggests changes. It makes a change only once she says yes. Its tools are Canva, HubSpot, Intuit QuickBooks, Shopify, Square and TikTok Ads; any other ad platform is reached via the `build-connector` skill.

**Stock.** Before promoting a bestseller she checks supply with `inventory-planner`. It tracks how fast each item sells, warns her ahead of a stockout and drafts the reorders, using Google Calendar, Intuit QuickBooks, NetSuite, Shopify and Square.

**Support.** A customer has written in about a late parcel. Dana calls on `ticket-deflector`, which reads the email, looks up that customer's order and history, and drafts a reply suited to the situation. Gmail, HubSpot, Shopify, Stripe, Atlassian and Zoho Desk are among the tools it uses. She reads the draft before it goes out.